**Q: We route Claude apps gateway traffic to Amazon Bedrock and want our guardrail's prompt attacks filter to work. Do we have to add the input tags ourselves?**

The gateway can add them. Claude Code 2.1.316 (October 31, 2026) added `guardrail.input_tagging` on Claude apps gateway Bedrock upstreams, meaning the Bedrock destinations the gateway sends requests to. The setting wraps prompts in the input tags that an Amazon Bedrock guardrail's prompt attacks filter needs. If you want the system prompt tagged too, use the value `all_messages_and_system`:

```
guardrail.input_tagging: all_messages_and_system
```

The option was added for Bedrock upstreams of the gateway specifically.